Claude Science can send parameter sweeps and machine learning (ML) modeling to outside compute. Anthropic's product guide names two destinations for this dispatch: SLURM, a job scheduler for computing clusters, and a remote GPU. The use case appears in the guide's "Analyze" stage, alongside the genomics, proteomics and cheminformatics workflows that Claude Science runs as end-to-end pipelines.